A new reviewer at a software firm, Elena, opens a stored Claude API message in her team's tool and asks why she is able to see this one when most message IDs return nothing. Her colleague had been typing an explanation into each case by hand.

The answer is already in the data. Each item from Get Review Item (`GET /v1/compliance/review/items/{item_id}`, a beta Compliance API endpoint in the Claude API) carries a `read_reason` field that states why the item is readable.

```json
"read_reason": {"type": "safeguards_review"}
```

The type `safeguards_review` means that Anthropic flagged the item for your organization to review. The tool can turn that value into a label and drop the manual note. New `read_reason` types can appear, so the tool should also accept a type it doesn't know.